**Q: When `crm-autopilot` isn't sure which HubSpot contact I mean, it shows me names and companies so I can tell them apart, but it links records by ID. Have I got that right?**

Yes. The `crm-autopilot` skill in Anthropic's Small Business plugin reads `firstname`, `lastname` and `company` from HubSpot contacts and displays them to the user during ambiguity resolution, the step where it is unclear which record is meant. Linking is a separate job for a separate field: the skill reads `hs_object_id` from the contact and uses it for association with deals and activities. The three descriptive fields are what you see, and `hs_object_id` is what ties the contact to other records.